**Q: What counts as "visual specifications" in a design-handoff spec?**

In the `design-handoff` skill, which belongs to the design plugin in Anthropic's anthropics/knowledge-work-plugins repository, the visual specifications of a developer handoff have four parts. Exact measurements come first, with padding, margins and widths named as examples. Design token references follow; tokens are named design values, and the skill mentions colors, typography and spacing. The third part is responsive breakpoints and behavior, that is, the screen widths at which the layout changes and what it does there. Component variants and states complete the list.